# Troubleshooting: corporate launcher sessions in Claude Desktop on 3P

These entries apply when Code sessions in Claude Desktop on 3P are meant to start through a corporate launcher, the organization's own program for starting Claude Code.

**The connection test passes, but every Code reply says that Claude Code has no working credentials.**
The launcher is supplying no credential. A session starts even without one, so a successful start is no evidence. The connection test, the Claude tab and session titles don't go through the launcher and rely on the credential in Claude Desktop's configuration. After fixing the launcher, confirm by sending a message in a Code session.

**The launcher never runs for one user on Windows.**
Find out where the session runs. Sessions on a Windows device itself, in WSL, or on a Windows host over SSH start without a launcher. Launchers work on macOS or Linux devices and on macOS or Linux SSH hosts.

**An SSH host names the launcher, yet one device's sessions ignore it.**
Check `claudeCodeProcessWrapperEnabled` on that device. Where it is `false` or missing, the device skips the host's launcher, whether or not you manage the device. Claude Desktop then starts the Claude Code engine on the host directly, with the device's inference credential or with the user's AWS or Google sign-in on the host. The exception is a credential of a kind that is refused on a remote host: Claude Desktop refuses that SSH session at the start.

**The card `Your organization's launcher on <host> didn't start Claude Code during setup` appears.**
The version check, in which Claude Desktop's remote server runs the launcher with the engine's path and `--version`, failed before its time limit. A session doesn't start unless that run ends with status 0 within the limit.